**"Make access efficient" in practice**

"Make access efficient" is a way to keep bulky data out of the model's context on the Claude API. For a long document, it means a tool that returns only the page or the fields the task needs. For tabular data, it means code execution, which lets the model query a file in a sandbox. Either approach can cost an extra call, tokens elsewhere or extra fetching turns, and the eval decides what to keep.